**Briefing: Claude Tag in Slack reaches general availability**

*What changed.* Anthropic's changelog on claude.com announced that Claude Tag in Slack became generally available. The release followed a public beta of the feature.

*What it is.* Claude Tag in Slack is a way to give Claude work from inside a Slack conversation. A person who is dealing with a problem in a channel tags Claude into it, meaning that they mention @Claude in a message, and passes the task along.

*Which plans have it.* The feature is offered on two Claude account types, Team and Enterprise.

*What has to be in place first.* Two conditions apply before anyone can hand Claude a task this way. A Claude organization Owner must have set up Claude Tag in Slack, and Claude must have been added to the channel in which the request is made. When both are true, the people in that channel can tag Claude.

*What happens after a tag.* When @Claude is tagged on a request in a thread, three things follow in that thread:

- Claude posts a checklist.
- Claude keeps that checklist updated.
- Claude shares the result.

The request, the checklist and the finished work therefore all appear in one Slack thread.